The verifier keys endpoint belongs to the Access Transparency transparency log (beta) in Anthropic's Compliance API. It serves, in-band, the public keys that sign checkpoints, which are the statements committing to the log's contents. In a planned key rotation, Anthropic adds the new key to the list before that key starts signing and leaves earlier keys listed. As a result, checkpoints you already hold keep verifying after the rotation.